**Keeping agent-supplied data out of the decision**

Who approved a step, and which values it runs with, are two things the agent shouldn't supply. Write the approval down based on what the approver did, and pull details such as a payee from data you already hold, so that the agent passes only an identifier like a refund's ID. This design suits any custom tool that takes a risky step in Claude Managed Agents when async tools, called from the agent's scripts, are in use. The beta header is `managed-agents-2026-04-01`.